An analyst opens a company presentation and finds that much of what she needs sits in bar charts and line graphs rather than in paragraphs. A tool that reads only words would miss it, so she asks whether this mattered to anyone building AI analysis for investors.

It mattered to BlueFlame AI, a Claude Platform customer that gives small investment teams enterprise-grade analytical capabilities. Anthropic's BlueFlame case study states that Claude's vision capabilities, meaning its ability to work with visual content as well as text, were crucial for analyzing financial documents rich with charts and graphs. The case study lists this point among the factors behind BlueFlame's choice of Claude, next to trust, security, consistency and reliability. It describes BlueFlame's experience and does not name the Claude model version involved.